**Q: Old SSH server, DSA key, Claude Desktop Code sessions. Does this still work after v20.24353.0?**

Both the key and the server may need attention. Claude Desktop v20.24353.0, released on 2027-01-05, removed DSA keys and the `diffie-hellman-*` key exchanges from its built-in SSH client. On third-party deployments without the Enterprise Admin Console, it also removed those key exchanges from OpenSSH.

Replace the DSA key first. For the key exchange, you have two options: update the old server, or add `ecdh-sha2-nistp521` to `KexAlgorithms` in the server's `sshd_config`. The key exchange fix doesn't cover the DSA key, which has to be replaced whichever option you choose.